Before approving Claude for her company, an IT administrator wants a plain list of what it will read in calendars, Teams and the staff directory. The Microsoft 365 connector for Claude requests delegated permissions, meaning it acts for each user and reaches only what that user can already view.

Calendar reading relies on Calendars.Read and Calendars.Read.Shared, the second covering calendars shared with the user. Teams chats use Chat.Read and ChatMessage.Read for messages, Chat.ReadBasic for metadata and ChatMember.Read for participants. Teams channels use Team.ReadBasic.All for team names and descriptions, Channel.ReadBasic.All for channel names and descriptions, and ChannelMessage.Read.All for channel messages.

Two permissions concern the directory. User.ReadBasic.All reads basic profile information for all users in the organization, and People.Read finds people, for example to start a chat with them.